**A second look at the numbers**

A finance director has been embarrassed before by a balance sheet that did not balance. Before approving an agent that builds three-statement models, he asks whether anything checks the spreadsheet once it is written, and whether the checker could change it.

The Model Builder managed-agent template in Anthropic's anthropics/financial-services repository assigns that check to a leaf worker called `auditor`. After the `builder` worker writes `./out/model.xlsx`, `auditor` re-checks ties and balances. Re-verification is one of the two stated purposes of dividing the template into workers, alongside artifact isolation.

The tools available to `auditor` are `Read` and `Grep`, and it has no connectors. It lacks `Write` and `Edit`, which belong to `builder`, the template's only Write-holder. The read-only CapIQ and Daloopa connectors belong to `data-puller`.